**Should the compaction call use a slimmer prompt or tool list?**

Not if you want the thinking in retained turns to survive. On `claude-mythos-5-2` and other models with preserved thinking, three groups of Claude API requests have to match: those that generated the thinking, the compaction request, and everything sent afterward. Trimming the tool definitions or swapping in a different system prompt for the summary call breaks that match. An unreferenced tool marked `defer_loading: true` is the sole exception. This is the condition in beta compaction (`compact-2026-09-04`) that `system` and `tools` don't change.